Copying names between two browser tabs is how an analyst at a regional electric utility currently matches Claude events with VPN and sign-in logs. A developer is asked to automate it, so that one person's actions land on a single timeline in the SIEM, the system that collects the utility's security logs.

The Activity Feed of the Compliance API supplies the Claude side as `Activity` records that describe who did what and when. Five fields serve as join keys:

- `actor.user_id`
- `actor.email_address`
- `actor.ip_address`
- `actor.user_agent`
- `created_at`

The developer maps each field to the matching column in the SIEM: email address to the directory identity, IP address and user agent to network and sign-in logs, and `created_at` to the event time. New events are queryable within 1 minute of occurring. The joined records show events such as authentication or file uploads, without prompt or response text.